A developer aiming for a higher Claude Platform usage tier can't get there by accumulating plan credits month after month. Progress toward the next tier ignores the monthly API credits that come with Claude Max, Ultra, and Team plans. Their sole tier effect is the floor that a linked Console organization receives: Start at minimum, and Build at minimum if the monthly amount exceeds $200 USD.